**Q: Enterprise plan. Is Claude in Chrome on or off out of the box?**

It is on by default, with two exceptions. If your organization has already disabled the Claude in Chrome browser extension, it remains disabled. And in organizations that have enabled HIPAA, the extension stays off until an Owner turns it on in Organization settings > Claude in Chrome (claude.ai/admin-settings/browser-extension). So an Enterprise organization that never disabled the extension and hasn't enabled HIPAA has it switched on already, while an organization with HIPAA enabled needs a deliberate step from an Owner, using the **Enable for your team** toggle on that page.